An agency account manager has agreed to put a client's competitor into the ad library, and with a meeting coming up he asks how many separate steps that takes and how long he will wait.

With QuickDesign it takes one call. Running `quickdesign spy add` with the brand's Facebook input sends a request to QuickDesign's backend service, called the BFF, which does three things within that request. It inserts the brand's row into the Spy Brands library, QuickDesign's collection of competitor ads. It has an LLM assign the brand a category. It also triggers an initial scrape of the Meta Ad Library, which takes about 10 seconds.

```bash
quickdesign spy add <fb-input>
```

The QuickDesign skill has Claude obtain the user's confirmation through `AskUserQuestion` before making the call, since the endpoint is paid and has no rate limit.